**Why are agent definitions `.md` and not `.yaml`?**

*New here. Environments for `ant apply` are YAML, so a Markdown file for a Claude agent surprised me. What goes where?*

An agent file for `ant apply`, the `ant` CLI command (2.18.0 or later) that syncs Managed Agents resources, has two parts. The YAML frontmatter, meaning the block between the `---` lines, carries the agent config such as `name`, `model` and `tools`. The Markdown text after it is the system prompt.

```markdown
---
name: Summarizer
model: claude-sonnet-5-6
---

You are a helpful assistant that writes concise summaries.
```

Saved as `agents/summarizer.md`, this defines an agent named Summarizer on `claude-sonnet-5-6`, with the last line as its system prompt.